**HTTP 401 or 403 from an MCP server with a helper-supplied credential**

When a Model Context Protocol (MCP) server replies to Claude Code's connection with HTTP 401 or 403, and the `Authorization` header came from the server's `headersHelper` command, the connection counts as failed. Claude Code doesn't try OAuth next, because a helper that supplies `Authorization` disables that fallback for the server. The helper has to return a credential that the endpoint accepts. The message for this case starts with `Server rejected the Authorization header minted by the configured headersHelper`.